Yuki, a front-end developer, has spent an hour switching tools on and off in the Chief of Staff breakout of Anthropic's agent-sdk-workshop repository. The board briefings still are not what she wants, and she has not touched the agent's instructions once.

In this exercise, most of the improvement comes from the system prompt, the standing instructions that she edits in `config.py`. The way to work on it is a short loop: edit the prompt, run the agent, read the output, and edit the prompt again. She runs the agent after each change:

```bash
./workshop breakout chief-of-staff
```

The command is run from the repo root. For her first passes, the breakout suggests three kinds of addition to the prompt: output structure, guardrails and prioritization.